**Recording how a project is set up**

Which runtime to use, how to configure a fresh environment, and how database changes must be made are all facts that a CLAUDE.md project file can state. For its sample task scheduler, Anthropic's guide "Scaling agentic coding across your organization" specifies Node.js 18+ managed with nvm, names `npm run setup` as the initial configuration command, and requires a migration file in `/migrations` for every database change. These entries sit under the heading `## Development Environment`.